A Claude Enterprise administrator who wants to see how far adoption has spread, what the usage patterns look like, or how well seats are utilized opens the usage analytics dashboard. A different question, such as which admin changes were made, what users did, or which conversation events occurred, is answered by the audit logs, which track those three categories.